**Who keeps track of a running tool call?**

Some tool calls take a long time, and something has to happen in the meantime. Claude Platform has two features named "async tools" that handle this wait. They are separate features and divide the work differently.

In the Messages API, the bookkeeping belongs to the developer. Application code informs the model that a call hasn't finished, then supplies the result later. In Claude Managed Agents, the server takes over that job, and any one call gets at most one result.

A Managed Agents session does not behave this way out of the box. If the create request has no `async_tools` field, the session is treated as `{"type": "disabled"}`, and the agent does nothing else until its tool calls have results. A user who sends a follow-up question during a slow lookup waits along with the agent. To ask for this blocking behavior, omit the field or send the disabled value. Sending `null` produces a 400.

With `{"type": "enabled"}`, the agent moves on to other work and can answer messages while calls are in flight. Three consequences come with that freedom:

1. The client has to answer calls in a different way than it does for a blocking session.
2. Runtime and token cost may increase.
3. An approval, meaning a call that waits for someone to allow or deny it, pauses that one call. The agent itself is not paused.

The third consequence can settle the decision alone. Suppose a person reviews a proposed file deletion and expects everything to stand still until they answer. An async session gives no such pause, because the agent may continue elsewhere while the deletion waits. When all work must stop during a human decision, create the session without async tools.